**Environment fingerprint for an eval baseline**

An environment fingerprint is a record of the conditions under which a baseline was measured when hill-climbing a Claude-powered app against a fixed eval. The baseline is the run of the unmodified app, and its fingerprint contains:

- the repo commit
- the lockfile hash
- local patches or stubs
- disabled tools
- the model id

The fingerprint is verified again before each round's run. If it has changed, the baseline is taken again, because the comparison between the round and the old baseline is broken either way.